**Message threads and resumption: who holds which state**

Message threads on the Claude API divide the work with your application when a request enables Resumable Messages (beta). The thread's share is the complete blocks of the turn. Your share is the resumption token, the value that continues a paused turn. Your application should also keep its own copy of the conversation and of the complete blocks, since server storage for a thread expires long before the token reaches its end.